A newsroom's tooling team archives Claude organization events with back-to-back time ranges, each starting exactly where the last ended. A spot check that re-fetches yesterday morning turns up a record that the archive never received.

Clean tiling on the Compliance API's Activity Feed does not cover late indexing. Window polling filters by `created_at.gte` and `created_at.lt`, so an activity that indexes (becomes queryable) after its window has closed never appears in a later window.

The remedy has two parts. First, deduplicate on the activity `id`, so that reading a record twice stores it once. Second, pick one way of looking back:

- Widen each new window so that it overlaps the previous one by a few minutes.
- Run a periodic reconciliation pass that re-queries an older window.

The team chooses the overlap: a window that formerly began at 08:00 now begins at 07:55, and repeated `id` values are skipped.